**Decision guide: reading `diagnostics` in a Claude Messages API response**

The `Message` object that `POST /v1/messages` returns has a `diagnostics` field for request-level diagnostics. It reports on prompt-cache divergence, meaning that the prompt cache could not fully reuse the prefix from the request identified by `diagnostics.previous_message_id`. Ask these questions in order.

**Is `diagnostics` itself `null`?** Two situations produce that value. Either the request did not supply `diagnostics`, or it did and the API detected no prompt-cache divergence. The response looks the same in both cases, so check what your request sent before concluding that nothing diverged.

**Is `diagnostics` an object whose `cache_miss_reason` is `null`?** The diagnosis is still pending. The response was serialized before the background comparison completed, so record the outcome as unknown and not as a clean result.

**Is `cache_miss_reason` an object?** It explains why the prefix could not be fully reused, and its `type` names the reason. The value `"model_changed"`, carried by the `CacheMissModelChanged` object, means that the request's `model` or its `speed` differs from the previous request's. Despite the name, an unchanged `model` does not rule this reason out, so compare `speed` as well.

```python
def cache_status(message, sent_diagnostics):
    diag = message["diagnostics"]
    if diag is None:
        return "no divergence detected" if sent_diagnostics else "not requested"
    reason = diag["cache_miss_reason"]
    if reason is None:
        return "pending"
    if reason["type"] == "model_changed":
        return "model or speed differs"
    return reason["type"]
```

This Python function takes the parsed JSON response and a flag that the caller sets when its request supplied `diagnostics`.